**Q: I switched cross-matter context on in the ip-legal plugin. So now every skill pulls in all my matters automatically, yes?**

No. Turning the flag on makes cross-matter reads possible, but it does not make them automatic. Under the matter-workspace skill in Anthropic's claude-for-legal repository, when the `Cross-matter context:` flag in the practice-level CLAUDE.md is `on`, a skill may read files across matter folders only when you explicitly ask it to. The skill's example of such a request is "show me every enforcement letter we've sent on this mark across matters". Unless you ask for a cross-matter view, the default is still to load only the active matter.